**Semantic search, BM25 and reranking in one RAG guide**

To improve how a retrieval-augmented generation (RAG) system performs, a developer can pair semantic search, BM25 search, and reranking with contextual embeddings, meaning embeddings of chunks that have had relevant context added beforehand. Instructions for using these together appear in the `capabilities` directory of the GitHub repository anthropics/claude-cookbooks, in the guide titled "Retrieval Augmented Generation with Contextual Embeddings".